A reviewer who wants proof of receipt for a response file has one value to look for. In Enterprise Frontier Safeguards (beta), the reviewer opens the file for the Safety Case (the investigation request being answered) under `review-cases/` in the Case bucket, after it has closed, and reads the reason recorded with its status. An empty reason settles nothing, since it can be `null` although the response arrived. Receipt is confirmed when `status.reason.type` holds `responded`.